**Q:** I'm about to wipe my old laptop. My Claude Science desktop app projects are synced to my Claude account, so that's safe, right?

**A:** No, don't erase it. The standalone Claude Science app saved your projects, chats, and saved files on the computer or server where you used it, not in your Claude account. That work isn't deleted when app access ends, but it doesn't move to Claude automatically, and you can't open it in the app once your access is over.

Your laptop may hold the only copy. Keep the `.claude-science` folder, along with any other data location you chose for the app. To get a copy into your Claude account, use claude.ai/move-claude-science; on Team and Enterprise, an admin may need to allow this first.